An explicit `allowed_hosts` list under `limited` networking is how a Claude Managed Agents (beta) cloud environment applies the principle of least privilege. Grant the agent the minimum network access it requires, and audit the listed hosts regularly. In this Python SDK example, the list holds a single host.

```python
environment = client.beta.environments.create(
    name="api-access",
    config={
        "type": "cloud",
        "networking": {
            "type": "limited",
            "allowed_hosts": ["api.example.com"],
        },
    },
)
```